Owen, a data analyst, runs Claude Code with permission prompts bypassed so that reports get built without interruptions. One afternoon Claude tries to finish logging in to an outside service for him, and a confirmation appears anyway. He assumes that his mode was switched off.

His mode is intact. The service is an MCP server, a tool provider that Claude Code connects to, and Claude has a tool for finishing a sign-in to such a server. Claude Code 2.1.323 (November 12, 2026) changed that tool so that it asks the user to confirm, even in bypass and auto modes. Owen confirms and the sign-in can be finished.

Some situations leave nobody to ask, `dontAsk` mode being one example. There the route is the `/mcp` command, which the user runs instead of having Claude finish the sign-in:

```text
/mcp
```